**Token counting doesn't change anything, so it's basically a read, right? I planned to give my estimator tool the viewer role on Claude Models on Google Cloud (Anthropic managed).**

The roles don't draw the line there. In Claude Models on Google Cloud (Anthropic managed), `roles/claude.viewer` (display name Claude Viewer) is read-only and holds just the `get` and `list` permissions on workspace resources. Counting tokens isn't among them. It comes with `roles/claude.user` (Claude User), in the same group as sending messages. So among the predefined roles, your estimator's identity needs at least `roles/claude.user` on the Google Cloud project, and so does anything that sends messages. `roles/claude.admin` also covers both actions, because it allows everything Claude User allows.